Three kinds of change define a living suite, meaning an eval that continues to evolve after it is built. First, failure modes newly seen in production become cases. Second, saturated items are hardened so that they are more difficult. Third, the judge that grades outputs is re-calibrated when it drifts. The practice is worth suggesting for any eval that compares Claude models, prompts or configurations.